A language school records practice phone calls on Zoom Phone, and old takes pile up. One tutor wants to tidy his own recordings from an app, while the administrator wants to tidy everyone's.

Both jobs use the same three APIs, according to the classic OAuth scopes reference in the Zoom plugin's oauth skill (`partner-built/zoom-plugin` in `anthropics/knowledge-work-plugins`). They are Delete a call recording, Update Auto Delete Field and Update Recording Status. Each is associated with `phone_recording:write` and with `phone_recording:write:admin`. The difference is reach. The reference describes `phone_recording:write` as "View and manage your call recording information" and `phone_recording:write:admin` as "View and manage all users' call recording information." The tutor's app would request the first scope, and the administrator's app would request the admin scope.